In a genealogy research chat written in C#, a hand-rolled wrapper class catches declined requests, resends them to a second Claude model, and tracks each conversation in a dictionary. The app runs on a platform where the server-side `Fallbacks` parameter isn't documented, meaning neither the Claude API nor Claude Models on Google Cloud (Anthropic managed).

The Anthropic C# SDK supplies this pattern as `BetaRefusalFallbackHandler`, in the `Anthropic.Helpers` namespace. It goes into `Handlers` on the platform's client, shown here on `AnthropicClient`. Per-conversation state comes from `BetaFallbackState.Create()` and is scoped with a `using` block:

```csharp
var client = new AnthropicClient { Handlers = [new BetaRefusalFallbackHandler { Fallbacks = [new("claude-opus-4-8")] }] };

var fallbackState = BetaFallbackState.Create(); // one per conversation
using (fallbackState.Use()) { /* this conversation's calls */ }
```

The handler is unavailable to any `claude-sonnet-5-5` request that sends `between_tools`.